A developer is building a release assistant in which Claude kicks off a test suite that takes minutes. Her current code blocks on the test run, so a quick question such as "which packages are in this repository?" sits unanswered until the suite ends.

Async tools on Claude Platform fit this case, on the models that support them. She writes an async tool loop, a program that calls the Messages API directly and takes on four jobs. It runs the slow tool in the background. It answers wait calls, which are Claude's calls to the `wait` tool. It sends late results, meaning the final output of a call that was first reported as running. Finally, it ends each call that it stops. Anthropic's tutorial builds such a loop around a slow `run_tests` tool and a quick `list_packages` tool, and takes about 15 minutes.